**To let Claude Tag reach a Google host with no credential attached, can I simply add it as an allowed domain?**

Take the host off your connections first. In the Google Cloud connection's **Edit connection** dialog, remove it from **Allowed hosts**. If a wildcard such as `*.googleapis.com` covers it, replace the wildcard with the hosts where Claude needs the identity. If no host would remain, remove the connection instead. Repeat this for every other connection and connector in the channel that covers the host, then add the allowed domain.

This suits hosts where Claude doesn't need the identity. On a shared host whose paths don't name your own bucket or project, Claude could send data to other Google customers' projects, and path patterns can't prevent it.